**Q: Enterprise Grid question: one Slack channel is set up under two workspaces. Which Claude Tag settings cross over between them?**

Only `enabled` (`Enabled` in C# and Go), the on/off switch for Claude, and only a `true`. When neither the channel nor its own workspace sets `enabled`, a `true` stored for that channel under the other Grid workspace takes priority over your organization's Slack defaults. The model, instructions and remaining settings never travel this way.

Treat the reported value with some caution. A read with inherited values (`include_inherited` set to `true`) shows that `true`, yet in channels shared across workspaces Claude might follow your Slack defaults alone, and no response reveals it. This is part of the Claude Tag API beta, open only to Claude Enterprise organizations.